**Q: After I approve a spend limit increase request via the Claude API, how can I tell it worked, and what do I get back?**

A successful call to the beta Approve Spend Limit Increase Request endpoint (`POST /v1/organizations/spend_limit_increase_requests/{spend_limit_increase_request_id}/approve`) returns HTTP 200 with the request object. Its `type` is `"spend_limit_increase_request"` and its `status` is `"approved"`.

The object has nine more top-level fields. `id`, `created_at` and `period` describe the request, and `actor` says who submitted it. `resolution`, `resolved_at` and `resolved_by` record how, when and by whom it was resolved. `spend_limit` is a configured spend limit, and `spend_summary` is the per-member effective-limit report row.